# Administrator's checklist: Claude Code releases of March 10–13, 2026

Several Claude Code releases in mid-March 2026 changed behavior that matters to people who manage installations for others. Running `claude --version` shows which version a machine has installed.

**1. Windows managed settings path (breaking change).** Version 2.1.75 (March 13, 2026) removed the deprecated fallback location `C:\ProgramData\ClaudeCode\managed-settings.json`. The managed settings file belongs at:

```
C:\Program Files\ClaudeCode\managed-settings.json
```

Check any deployment script that still writes to the `ProgramData` path.

**2. Default Opus model on cloud providers.** On Bedrock, Vertex, and Microsoft Foundry, version 2.1.73 (March 11, 2026) moved the default Opus model from Opus 4.1 to Opus 4.6. That release also introduced the `modelOverrides` setting, which maps entries in the model picker to custom provider model IDs. Bedrock inference profile ARNs are one kind of ID it can map to.

**3. Corporate proxies.** When OAuth login or a connectivity check failed because of an SSL certificate error, 2.1.73 began giving actionable guidance. The guidance covered corporate proxies and the `NODE_EXTRA_CA_CERTS` variable.

**4. Plugin marketplace hosting.** Version 2.1.72 (March 10, 2026) added support for marketplace git URLs that lack a `.git` suffix, as with Azure DevOps and AWS CodeCommit.

**5. Context window by plan.** With 2.1.75, Opus 4.6 received the 1M context window by default on the Max, Team, and Enterprise plans. Before that release, the 1M window required extra usage.

Item 1 is the only one of the five that was labeled a breaking change, so it should be handled first on Windows fleets.